**The two phases of orchestrator-workers**

The orchestrator-workers pattern in the Claude Cookbook operates in two phases. The first is analysis and planning: the orchestrator, a central LLM, is given the task and its context, analyzes which approaches would be valuable, and writes structured subtask descriptions in XML format. The second is execution, during which worker LLMs carry out the subtasks that the orchestrator described.